**Q: New admin here. Where in claude.ai do I find a Claude Enterprise MCP tunnel, and can I revoke a certificate authority that looks unused while I'm tidying up?**

A: The tunnel's page is under **Organization settings > Tunnels** in claude.ai, at https://claude.ai/admin-settings/tunnels. The person who opens it for a repair is an Owner, meaning someone with the Owner or Primary Owner role.

Hold off on the tidying. Revoking a certificate authority (CA) is something you do only when a documented step or fix sends you to that procedure. The same rule covers running the tunnel's setup component. If no install step or troubleshooting fix that you're following has told you to revoke a CA or run setup, do neither.